A puzzling symptom shows up in a spreadsheet-formula helper powered by Claude. The developer made the model think less deeply to save money, ran his eval, and wrote down the cases that failed. On the next run those cases passed and different ones failed. His plan to patch the prompt for each listed case no longer has a stable target.

He lowered Claude's effort level, and this is how reduced effort shows up in an eval-driven cost-reduction search. It does not make a fixed set of cases fail. The failures move between runs, because shallower thinking fails wherever the margin is thin. A list of failing cases from one run therefore does not identify what the lower effort broke.

He should drop the list as a basis for the decision. Running the eval multiple times and comparing aggregate quality will show whether the lower effort level is no worse than the higher one.